`anthropic.Anthropic()` creates the Python client that carries both read calls of the Claude Rate Limits API. `client.organization.rate_limits.list()` lists organization-level limits, and `client.organization.workspaces.rate_limits.list()` takes a workspace ID and lists that workspace's overrides. Looping over either result fetches further pages automatically. Both are Admin API endpoints, and the default client reads the Admin API key from `ANTHROPIC_API_KEY`.

```python
client = anthropic.Anthropic()

org_limits = client.organization.rate_limits.list()
overrides = client.organization.workspaces.rate_limits.list(
    "wrkspc_01JwQvzr7rXLA5AGx3HKfFUJ"
)
```